Rollup mode on the Claude API's Get Chat Project Usage endpoint (`GET /v1/organizations/analytics/apps/chat/projects`, Claude Enterprise plan, `read:analytics` scope) is enabled by `starting_date` and aggregates results over a date range. Addable counters are summed across days. A distinct count is never summed where summing could double-count. Depending on the field, its range value is recomputed exactly over the window, approximate with typical error under 2%, or null. For creation-event counts, whose per-day values cannot overlap, the value is a per-day sum that is itself exact.